None of the adverse event subsections in a drafted protocol may be skipped, and their regulatory definitions must be complete. The requirement covers 8.3.1 through 8.3.9, which begin with the definitions of adverse events and serious adverse events. The clinical-trial-protocol skill in Anthropic's life-sciences GitHub repository flags this rule as critical in its Step 4 instructions to Claude, found in `references/04-protocol-operations.md`.